**When an account lacks access to the selected model**

If the account running Claude Code can't use the selected model, Claude Code can retry the request on a different one. The `/model` command is how the user then selects a model that the account does have access to. This situation is recognizable by the text that Claude Code displays, with the two model names filled in: `Switched to <fallback> because <model> is not available`.